Pointing existing SDK code at a Managed Agents server that you run yourself changes which key the code sends. The API of self-hosted Claude Managed Agents matches that of Anthropic's hosted service, but the credential differs. Where the code would present a Claude API key to the hosted service, it presents the server API key to your server, since that key plays the same role there. A Claude API key can still have a place in the deployment, as the server's own inference credential for model calls.